A semiconductor test house created a credential by hand for the workers that run its yield-analysis agents. The developer has started searching the Helm values for a setting that would refresh it.

The Helm charts of self-hosted Claude Managed Agents renew only the environment key that they created themselves. A key you created for your own workers also lasts 365 days, and you replace it with the admin CLI, `cma-server-admin`, found at the top of the release archive.

Three subcommands handle environment keys. `mint-key` creates a new key for an environment, `list-keys` is how you find an existing key's ID, and `revoke-key` revokes a key by that ID. The replacement runs in order: mint the new key, move the workers over to it, and revoke the old key when no worker uses it anymore.